Checking messages, creating follow-up To Dos, and changing both who is on call and the way that person is reached are three jobs that one Claude marketplace plugin says it covers. The messages in question are a user's Answering Service Care messages, and the plugin whose claude.com listing describes these functions is Answering Service Care, built by the company with that name.